The on-call runbook for a cinema chain's showtime assistant has an empty page titled "tool calls failing." Its author wants a short checklist that a tired colleague can follow from top to bottom.

The assistant reaches its tools through an MCP tunnel, a research preview feature of Claude Platform. A request through the tunnel can fail at three layers, and they should be diagnosed in this order:

1. The outbound connection to the tunnel edge. Start with the cloudflared logs.
2. The inner TLS from Anthropic to your proxy. A rejected certificate shows in the proxy log as `tls handshake failed`.
3. Routing and IP validation toward the upstream MCP server, where the proxy logs messages such as `no route for host` or `IP validation failed`.

Writing the runbook in that sequence keeps the colleague from editing routes while the outbound connection is still down.